`io.modelcontextprotocol/events` is the string used for capability negotiation in MCP Events, the Model Context Protocol's Beta extension for event subscriptions. A server that supports the extension advertises this identifier in its `server/discover` capabilities. On the client side, declaring it is optional: the client may include the same identifier in its per-request capabilities.